Removing a person from a Claude parent organization does not deactivate the parent-level API keys they created, because the parent organization owns those keys. To see who made each one, when, with which scopes, and for which organization, a parent owner or admin using centralized management (Enterprise plans, beta) opens the API keys page at admin.claude.com. A key limited to one child organization won't be found there; it has to be looked up in that child organization's own admin settings.